**Q: Where do rejected designs go in a binder-gauntlet dossier?**

They get their own table. Section 8 of the dossier template in binder-gauntlet, the de novo miniprotein binder skill in Anthropic's life-sciences GitHub repository, is called "Candidates set aside". Each row records four things: the candidate, the check it failed, the number from that check, and what replaced it. The dossier's Summary section draws on the same material in shorter form, stating how many candidates were set aside and the commonest reason for doing so.